**Q: Traffic is tiny this week, yet the Claude API keeps giving us `rate_limit_error`, and our loop has resent the same call all morning. Shouldn't it have cleared by now?**

Not necessarily, because 429 `rate_limit_error` has two causes on the Claude API. One is too many requests, and that kind is retryable. The other is a monthly spend cap, and a 429 caused by the cap is not retryable. With low traffic and retries that never succeed, the spend cap is the cause to check. Your loop's mistake is treating the status code alone as permission to retry. Work out which cause you are facing first, retry when it is request volume, and stop resending when it is the spend cap.